**Review Notes: A Teammate's Plan for Analyzing Code in a Claude Project**

Marco drafted this plan for studying a service with Claude's GitHub integration, which adds repository files to a private project (an unshared workspace whose chats use the same background documents):

> 1. Select every folder in the repository.
> 2. Reuse the project I set up before our big refactor, as it is.
> 3. Ask one question and keep whatever comes back.
> 4. Send Claude's answer to the team as the final design.

**On item 1:** Choose files deliberately. Include those central to the task and keep the selection within token limits. If the question concerns retry logic, select the files that implement and call it. To change an existing selection, open the repository in project knowledge, pick the files and folders, and select **Update**.

**On item 2:** Refresh first. A refactor is a major repository change, and this is also a new analysis, so both of the occasions that most call for a sync apply. Select **Sync now** on the repository in project knowledge to fetch the latest changes, and keep syncing periodically from then on.

**On item 3:** Leave room to iterate. Whenever Claude's first response needs clarification, ask follow-up questions and refine it. If an answer describes the retry path but is vague on failure, ask what happens when the retries give up.

**On item 4:** Change "final design" to "discussion draft." The recommended practice is to combine Claude's analysis with human expertise, using it to open the team's conversation about the design.